**Forty fields per song in a playlist builder**

A fitness studio's playlist builder lets `claude-sonnet-5-5` search a music catalog through the Claude Messages API. The developer forwards the catalog's raw reply in each `tool_result` block, the block that carries a tool's output back to Claude. Every track arrives with shard numbers, artwork paths, licensing flags and internal row references, although the next step is only choosing songs by tempo.

Tool responses should return only high-signal information. Bloated responses waste context and make it harder for Claude to extract what matters. Two changes apply. The first is to return semantic, stable identifiers, such as slugs or UUIDs, in place of opaque internal references. The second is to include only the fields Claude needs to reason about its next step. A trimmed track could look like this:

```json
{"slug": "night-run-remix", "title": "Night Run (Remix)", "bpm": 128}
```